A build engineer named Tomás had Claude Code send web requests to an internal logging service through a hook, and he had hand-written a fixed length value into the request's headers. After upgrading, he inspected the traffic and found that his number was not being used.

Tomás is using an HTTP hook, and the behavior is intended. Claude Code 2.1.326 (November 16, 2026) changed HTTP hooks to ignore two entries in their `headers` setting: `Content-Length` and `Transfer-Encoding`. From that release, the request's length came from its body instead. There is nothing for him to repair on the Claude Code side, since a value he types for either header has no effect on 2.1.326. He can delete both lines from the hook's `headers` setting so that the configuration reflects what actually gets sent.